For each toxicity, a dose modification table answers how severe it is, what action to take, how long to hold the drug, what dose level to restart at, and when to discontinue. Severity is given as a CTCAE adverse event grade, or as creatinine clearance (CrCl) in the kidney table. That column layout is used by the hematologic, hepatic and renal templates, and a fourth template covers intervention-specific toxicity. Claude is directed to produce 3-5 such tables, one per major relevant toxicity category, in Section 6.2 by the clinical-trial-protocol skill in Anthropic's anthropics/healthcare repository.